**Code review: two concurrent sessions with the Claude Agent SDK for TypeScript**

The submitted file, `summarize.ts`, runs two sessions at once:

```typescript
import { query } from "@anthropic-ai/claude-agent-sdk";

async function run(prompt: string) {
  for await (const message of query({ prompt })) {
    console.log(message);
  }
}

await Promise.all([
  run("Summarize the files in this directory"),
  run("Summarize the files in this directory"),
]);
```

**Comment 1: the sessions share a directory.** Two concurrent sessions mean two `claude` CLI subprocesses. Each gets its own process tree and transcript file, but both inherit the application's working directory by default. These sessions are meant to work on different folders, so each `query()` call needs a distinct `cwd` in its options.

**Comment 2: `cwd` also decides where state lives.** The project-tier `CLAUDE.md` memory file and the working-directory artifacts are located in the session's working directory. The user-tier file is elsewhere: `~/.claude/CLAUDE.md`, or `CLAUDE.md` under `CLAUDE_CONFIG_DIR` when that variable is set.

**Comment 3: top-level `await`.** The final `await` is outside any function. Either save the file with the `.mts` extension or set `"type": "module"` in `package.json`.

The revised file, `summarize.mts`:

```typescript
import { query } from "@anthropic-ai/claude-agent-sdk";

async function run(prompt: string, cwd: string) {
  for await (const message of query({ prompt, options: { cwd } })) {
    console.log(message);
  }
}

await Promise.all([
  run("Summarize the files in this directory", "/work/session-a"),
  run("Summarize the files in this directory", "/work/session-b"),
]);
```